`redirect` is the reason the Claude API records when it disables a telemetry destination (beta) because the endpoint answered a delivery with a 3xx status. The API never follows redirects when delivering OpenTelemetry spans. One such answer is enough, and the destination is disabled at once.

```json
{"state": {"type": "disabled", "reason": {"type": "redirect"}}}
```